**Q: I assumed the Claude Code engine inside Claude Desktop on 3P only talks to the model endpoint and the desktop window handles everything else. Is that accurate?**

It does more than that. The engine, called the agent, runs for every session in the Claude and Code tabs. Besides sending inference requests, it makes its own remote MCP connections, for example to a server bundled by a marketplace plugin or by a plugin the user added. In Code sessions it also makes its own web fetches and plugin installs.

Some similar-sounding traffic belongs to the app window instead: remote managed MCP servers, Web Fetch in the Claude tab, and sync of configured plugin marketplaces. The app and the agent resolve the proxy differently, so identify which one owns a failing connection.